The head moderator of a large gaming message board wanted evidence that training a small AI model on examples would help catch abusive posts. Anthropic reported a closely related experiment in its July 10, 2024 announcement on fine-tuning Claude 3 Haiku in Amazon Bedrock. Fine-tuning means training a customized version of a model for a tailored workflow. Anthropic fine-tuned Claude 3 Haiku to moderate online comments on internet forums, including identifying insults, threats and explicit content. By Anthropic's account, classification accuracy improved from 81.5% to 99.6%. Tokens per query, a measure of how much text the model handles for each request, fell by 85% at the same time. These figures come from Anthropic's own moderation experiment. The moderator could measure a custom model for his board by testing it through the Amazon Bedrock console or API.